**Q: My pipeline always makes Claude call one particular extraction tool. I figure adding some budgeted reasoning on Claude Haiku 4.5 can only improve it, right?**

Adding it will break the request. Budgeted reasoning is extended thinking (`thinking.type: "enabled"` with `budget_tokens`), and while it's on, forced tool calls return an error on the Messages API. You have to choose for that request: keep forcing the tool and leave the budget off, or keep the budget and stop forcing the call.

A second tool rule applies if the pipeline grows into several steps. Under extended thinking, thinking between tool calls needs a beta, so the budget alone doesn't provide it. Extended thinking is also deprecated, and adaptive thinking is recommended for models that accept it.